No alert right after a trial attestation does not show that detection is broken: the attest activity and the clear activity can each take a while to appear in the Compliance API Activity Feed. The trial itself needs a colleague who can attest but is off your list of attestation managers, plus an unattested control with a result nobody depends on, since that result may change until the attestation is cleared. Attesting and then clearing in this way exercises the Security posture allowlist rule.